# The Anthropic account team's role in offering EFS outside Claude Platform

Claude Platform is one of three places where a company can offer Enterprise Frontier Safeguards (EFS) to its customers. The other two are Claude Platform on AWS and Claude Models on Google Cloud (Anthropic managed). Setup on these two follows a different path from setup on Claude Platform, and several parts of it depend on the company's Anthropic account team.

**Supplier of the setup steps.** After an admin accepts the EFS terms, the company asks the account team for the steps that remain. Having the steps in hand is not permission to run them. The company begins only once the team confirms that its organization can offer EFS to its customers.

**Contact for three special cases.** Apart from the initial setup, four areas work differently on these two platforms:

1. EFS for the company's own team in an internal organization
2. One user profile for a whole application
3. A customer's own bucket and key
4. Getting the eligibility list

The first three all go through the account team. The internal organization case is worth singling out, because the Verification Portal, where the terms for offering EFS to customers are accepted, is the wrong place for it. A company that wants EFS for its own staff's work contacts the account team instead.

**Alternative sender of the eligibility list.** In the fourth area the account team is one of two routes. A company can download the list with the API from a Claude Platform organization that is approved to offer EFS and has accepted the EFS terms. It can also have the account team send the file.